**Does the Claude API name the cause when prompt caching misses, or do I have to diff requests myself?**

It names the cause if you use cache diagnostics. Send a `diagnostics` object containing the previous response's `id` as `previous_message_id`, and the API compares the two requests. The label arrives in `diagnostics.cache_miss_reason.type`, which discriminates a union of six values: `model_changed`, `system_changed`, `tools_changed`, `messages_changed`, `previous_message_not_found` and `unavailable`.

You get one label per response, and it describes only the earliest place where the requests diverged. A second problem further along the prompt can stay invisible behind that one. Repair the reported cause first, then run the comparison again to see whether anything else surfaces.